**`gen_ai.conversation.id` versus `anthropic.session.id`**

`gen_ai.conversation.id` and `anthropic.session.id` group the OpenTelemetry spans of a Claude Managed Agents session at two different scopes.

| Attribute | Scope |
| --- | --- |
| `gen_ai.conversation.id` | One thread; it holds the session thread ID |
| `anthropic.session.id` | The whole session with all its threads, across traces |

After grouping by `gen_ai.conversation.id`, sort the spans by start time and the thread reads as a transcript. Managed Agents tracing is available on the Claude API, Claude Platform on AWS and Claude Models on Google Cloud (Anthropic managed).